Yuki gave her team's model a friendly routing name on the LLM gateway. The model behind it accepts more than 200K tokens, yet developers on Claude Desktop on third-party (3P) notice that their sessions summarize themselves, a step called compacting, at around 200K tokens.

The name is the first thing to consider. On a routing alias, or another model ID that sessions don't recognize, the remedy is to declare a larger context window, provided that the model accepts more. After Yuki declares it, each developer relaunches Claude Desktop and starts a new session.

A second case applies if she had already set `supports1m` or marked the model and sessions still compacted near 200K tokens. Then the check moves to the gateway, where she would confirm that it accepts the header value for the larger window.